# Configuration audit: one Claude Haiku 4.5 ID reused on four platforms

A team copied its Claude API ID for Claude Haiku 4.5 into every environment of a service:

```python
MODEL_IDS = {
    "bedrock-runtime": "claude-haiku-4-5-20251001",
    "google-cloud-google-managed": "claude-haiku-4-5-20251001",
    "google-cloud-anthropic-managed": "claude-haiku-4-5-20251001",
    "microsoft-foundry": "claude-haiku-4-5-20251001",
}
```

Claude Haiku 4.5 predates the Claude 4.6 generation, and platforms write the IDs of those models in different ways.

**Amazon Bedrock (`bedrock-runtime`): change it.** Dated IDs there follow `anthropic.claude-{name}-{major}-{minor}-{YYYYMMDD}-v1:0`, which gives the base ID `anthropic.claude-haiku-4-5-20251001-v1:0`. The endpoint expects an inference profile ID, meaning the base ID with a prefix such as `global.` or `us.` in front. Check which prefixes are listed for this model. The prefix is not peculiar to dated IDs, as `global.anthropic.claude-opus-5-5` shows for a dateless one.

**Claude Models on Google Cloud (Google managed): change it.** This offering puts `@` before the date, following `claude-{name}-{major}-{minor}@{YYYYMMDD}`. The entry should read `claude-haiku-4-5@20251001`.

**Claude Models on Google Cloud (Anthropic managed): keep it.** Its format matches the Claude API, so the hyphenated date is right.

**Microsoft Foundry: look it up.** Foundry lists models from before the 4.6 generation by an ID that has no snapshot date, and its model table gives the ID to use. Amazon Bedrock (`bedrock-mantle`) and Claude Platform on AWS do the same, each with its own table. If the team later adds `bedrock-mantle`, it should take the ID from that table instead of reusing the dated `bedrock-runtime` value.